**I'm mapping each grant on the EFS verify role to a call Anthropic makes, and several don't seem to map. Are they mistakes?**

They are deliberate. Five statements in the verify role's policy, in the Amazon S3 Terraform setup file for Claude Platform's Enterprise Frontier Safeguards (EFS), cover calls that Anthropic did not make when the file was written. They are granted so that a later use needs no update: `ReadInventoryManifests`, `ListInventoryReports`, `ReadBucketTags`, `ReadIntelligentTieringConfiguration` and `DescribeBucketKey`.

Two details matter for your map. `ReadInventoryManifests` allows `s3:GetObject` only on `manifest.json` and `manifest.checksum` files under `inventory/` and `safeguards-data/inventory/`. `DescribeBucketKey` allows `kms:DescribeKey` on the bucket's key without the `kms:ViaService` condition that restricts the role's `kms:GenerateDataKey` and `kms:Decrypt` calls to S3.